"CORS blocked" is one of the common issues in Step 5 of the Debugging Guide for Autonomous Development, a prompt in the archived repository anthropics/riv2025-long-horizon-coding-agent-demo. The guide gives the demo's coding agent three checks for it. The agent inspects the backend CORS middleware, verifies that the allowed origins include `http://localhost:<frontend_port>`, where `<frontend_port>` stands for the frontend's port, and checks how preflight OPTIONS requests are handled.